**Questions and answers: running Claude through Microsoft Foundry and Azure**

*Can a team use Claude models in Microsoft Foundry?*
Yes. Claude models are generally available in Microsoft Foundry, and teams can access them through their existing Microsoft relationship.

*Which matters run through Azure?*
Azure handles three of them for teams that use Claude in Microsoft Foundry: billing, authentication and commitment retirement.

*Where can a developer learn to deploy and authenticate a model there?*
The claude.com webinar "Claude in Microsoft Foundry: Building agents for production" teaches this. One of its stated learning goals is to deploy and authenticate models quickly using Microsoft Foundry and Microsoft Azure.

*Does the webinar help with picking a model?*
It does. Viewers learn to choose the right Claude model by looking at their use case, their performance requirements and their budget.

*How does spending come up in the session?*
Money appears at several points in the webinar's description. Budget is one of the three considerations for choosing a Claude model. Billing and commitment retirement are among the items handled through Azure. Cost controls are part of the material on running deployments.

*What does it cover for large deployments?*
"Claude in Microsoft Foundry: Building agents for production" covers three kinds of control, namely governance, observability and cost controls, and how to apply them to manage production deployments of Claude at scale.